**Q: I bookmarked Anthropic's interactive prompting course on GitHub ages ago and finally opened it, only to find a warning that it isn't maintained. Does it say where I should go instead?**

It does. The notice in the README of Anthropic's Prompt Engineering Interactive Tutorial (repository anthropics/prompt-eng-interactive-tutorial) names two places to look: "Prompting best practices" and Claude Academy, which is at academy.claude.com. Those two pointers come directly after the explanation that the tutorial was written for models that have been retired and that the repository will be archived on or after December 21, 2026.